**Letting users on older Safari versions share their screen in Zoom web meetings**

A user on a Safari version earlier than 17 can still send a screen share if the app is built with Component View, one of two views in the Zoom Meeting SDK for Web. The other view, Client View, asks for both Safari 17+ and macOS Sonoma. In either view, sending a share is restricted to desktop browsers. These points are the screen sharing recommendations of the partner-built Zoom plugin for Claude, given in its browser-support reference.